**Q: The API uses `null` to clear a system prompt, but I'm in Python. What do I pass to get a Claude Managed Agents session on `claude-opus-5-6` with no prompt?**

Pass `None`, which is Python's `null`. Use the `agent_with_overrides` form, which replaces parts of an existing agent's configuration for a single session:

```python
session = client.beta.sessions.create(
    agent={
        "type": "agent_with_overrides",
        "id": agent.id,
        "model": "claude-opus-5-6",
        "system": None,
    },
    environment_id=environment_id,
)
```

Keep the `"system"` key in the dictionary, because omitting it makes the session inherit the agent's prompt. The agent's `tools`, `mcp_servers` and `skills` are inherited since they aren't listed. This `model` override replaces the agent's whole `model` object, so the session runs at the default effort of `claude-opus-5-6` and follows the workspace's default inference geo.